**I'm new to MCP tunnels in Claude Enterprise. Our research preview tunnel's page says "Use connect tokens for this tunnel". What leaked wasn't the Beta token, a Tunnels API key, a cluster, a host, or an Owner's account. What now?**

Your incident falls under the catch-all case, which also holds for pages that show a **Beta token**. Begin by comparing it with the compromise cases for MCP tunnels. If one matches, follow the compromised MCP tunnel response.

If none matches, use the standard leaked token response, which handles one kind of exposed token. An Owner finds it under **Setup tokens** or **Connect tokens** and selects **Revoke**. The certificates and tokens then get checked, and for a connect token only, new tokens are deployed to each cluster or host that used the leaked one.